Two policies at Beatriz's fintech startup cover the same host: one lets requests through and the other refuses them. She assumed that the one with the bigger number would win, yet her Claude Code sessions show the opposite result.

The ordering of agent proxy rules explains it. These rules decide what happens to a session's matching outbound requests, and the Compliance API (`GET /v1/compliance/activities`) records each creation as `ccr_agent_proxy_rule_created`. Its `priority` field tells where the rule is evaluated among the rules of its profile. A lower number is evaluated first, and the first matching rule decides the request.

If a request matches an enforced rule with `priority` 10 and another with `priority` 50 in the same profile, the rule at 10 decides. Beatriz can group the activities by `profile_id` and sort by `priority` ascending to read them in evaluation order as created.